**Does the wording of a gateway's block message matter?**

*Funny one: our LLM gateway's error says "You've hit your limit for this month," and Claude Desktop shows something other than what we wrote. I thought the text was just passed through?*

The wording does matter. Claude Desktop looks for certain phrases in error messages, and if your message contains one, the app can show its own card or text in place of yours. Yours includes "hit your limit", which is one of them.

Phrases to avoid include:

- "usage limit"
- "hit your limit"
- "hit your monthly limit"
- "out of usage"
- "budget exceeded"
- "credit balance is too low"

Reword it along the lines of "You reached your monthly spend limit of $500. Ask your manager for an increase." and return it with HTTP `402`.